Analytics & Search Console Skills, the Automations.app plugin listed in the Claude plugin marketplace, supports two ways of working with data. One is to use the official APIs for Google Analytics 4 (GA4) and Google Search Console. The other is to work from exports. Its listing presents these as alternatives: "Use official GA4 and Search Console APIs or work from exports."